An attachment object in `/claude-api hillclimb` eval data describes one artifact, a file that the evaluated Claude app consumed or produced. It sits in an `attachments` list and has a `kind`, such as `pdf`, `html`, `image`, `svg`, `json`, `text` or `file`, together with a `ref` path. An `alt` description is optional. The `ref` is written relative to the flow root, and that stays true whether the full viewer or the lite report gets built.

```json
"attachments": [{"kind":"pdf","ref":"baseline/inputs/case_3.pdf","alt":"source doc"}]
```